**Decision guide: propose first, or act directly?**

The PDF Viewer plugin in Anthropic's anthropics/knowledge-work-plugins repository gives Claude two ways to run its `/pdf-viewer:annotate` command. Which one applies depends on whether the user has said exactly what to mark.

*When the user has not given explicit instructions,* the AI-driven default applies. It runs through seven steps: Open, Understand, Propose, Apply, Review, Iterate and Finish. At Propose, Claude is told to describe the annotations it intends to make. Apply follows on the user's approval, through an `interact` call that batches `add_annotations` with `get_screenshot` of the affected page. The command asks for small proposals of 3–5 annotations per batch, so that the user can review them easily.

*When the user gives explicit instructions,* manual mode applies. The command's own examples are "highlight paragraph 3" and "stamp CONFIDENTIAL on every page". Claude is told to leave out the proposal step and carry out the request directly. Confirmation is not dropped, however: Claude is still to confirm the result with a screenshot.

The proposal is therefore the step that manual mode removes, while the screenshot belongs to both modes. The command's general tips point the same way. Related annotations should go together in a single `interact` call, and every batch should close with `get_screenshot` so that the user sees the result.